**Split metadata: fit and trade-off**

Split metadata makes OAuth sign-in work for an MCP server behind an MCP tunnel in Claude Enterprise by having the metadata documents (the authorization server's and the MCP server's) list one hostname for browsers and a tunnel hostname for Claude. Choose it when none of the cases for the other method, Tunnel OAuth configuration, applies: internal clients reading either document, documents you can't both edit, a preference against tunnel hostnames in them, or a server that adds its own issuer to the redirect. The `issuer` changes for each application that validates it, and connected members might need to connect again.